A backend developer's first task at claude.ai/code installed its packages without any setup. Her second project needs an environment variable, a preparation step before Claude begins, and different internet access, and she has been pasting instructions into every prompt.

Claude Code cloud sessions take these settings from a cloud environment, the saved configuration for network access and for what runs at session start. The environment named **Default** uses **Limited** network access, so sessions reach common package registries and other allowlisted domains. **Default** works as is for a first project.

For the second project, she can edit **Default** or create an additional environment. Either route lets her change the network access, add environment variables, or run a setup script before sessions start. Cloud sessions require Pro, Max, Ultra, Team, or an Enterprise seat that includes Claude Code.